The Type plugin for Claude keeps work organized in Spaces and Channels, the places in a Type workspace where teammates can find that work and build on it. Two things govern access, according to the plugin's Claude marketplace listing: the Type organization that the user selects during sign-in, and the permissions that the user already has.